The heaviest tool overhead among listed Claude models is 675 tokens for `tool_choice` `auto` or `none` and 804 for `any` or `tool`, on Claude Opus 4.7. In the same order, Opus 5 uses 286 and 406, Opus 4.8 290 and 410, Opus 4.6 497 and 589, Opus 4.5 496 and 588, and Opus 4.1 and Opus 4 (retired, except on some cloud platforms) 313 and 315. Opus 5.5 (286) and Opus 5.6 (285) have only an `auto`/`none` count. These figures measure the Claude API's automatic tool use system prompt, assuming one tool or more.